Jonas, a hardware hobbyist, copies text out of a PDF datasheet by hand for Claude Code, splits a 900-line firmware file into small pieces before mentioning it, and types full paths for dotfiles because they never appeared as suggestions. These habits date from early July 2025.

Later releases that month removed the reason for each. Claude Code version 1.0.58 (July 23, 2025) added support for reading PDFs. Version 1.0.53 (July 18, 2025) raised the truncation point for @-mentioned files, those referenced by typing `@` in the prompt, from 100 lines to 2000 lines, so his 900-line file fits, though a file beyond 2000 lines was still truncated. Version 1.0.64 (July 30, 2025) added hidden files to file search and @-mention suggestions.

With 1.0.64 or later, all three changes are included.